**Q: I'm new to this. If one of our systems has no MCP server at all, is that a dead end in Claude for Manufacturing?**

It isn't. When no MCP server exists for a system, the connector options step of the `onboarding` skill gives the access tier that the plugin's registry of known systems lists for that kind of system: REST API, OData, SQL or export.

The step also states what the `custom-connector` skill would need from the plant to build on that tier, such as an API user, a read-only database view or an export path. In its example output, Epicor Kinetic is listed as "REST API (registry, tier 3)", and the next step is "An Epicor API user with read access to jobs and parts".